A dental office's reminder service rewrites appointment notices in a friendly tone. The developer selected Claude Sonnet 5.5, sent `"thinking": {"type": "disabled"}` to skip reasoning, and got a 400 `invalid_request_error`:

```text
To turn thinking off on this model, send "thinking": {"type": "between_tools"} instead of {"type": "disabled"}. The model does not think before responding. The short updates it writes between tool calls come back as thinking blocks.
```

Claude Sonnet 5.5 does allow thinking to be turned off, but it uses `"between_tools"` where some other models use `"disabled"`. The corrected request sends `{"type": "between_tools"}` with effort at `high` or lower. Claude Sonnet 5.5 then responds without thinking first. If the service later gains tools, such as a calendar lookup, the response parser should expect `thinking` blocks holding the brief updates that the model writes between calls.